**Daily submission limit reached** is the message that the developer portal for Anthropic's directory (claude.ai/directory/manage) shows once an organization has used up its allowance of new submissions. That allowance is 10 submissions in any 24-hour period, and it applies to the organization as a whole. Saved drafts count toward the 10, and so do submissions that were withdrawn, so the message can appear even when fewer than 10 plugins were actually sent for review.